Late on a Friday, a junior sysadmin copies a sample gateway configuration so the finance team can try Claude in Excel on Monday. He is about to start the proxy and plans to deal with secrets afterward.

The order matters. Each example LiteLLM configuration for the Claude for M365 Office add-ins ends with this block in `config.yaml`:

```yaml
general_settings:
  master_key: os.environ/LITELLM_MASTER_KEY
```

It reads the proxy's master key from the `LITELLM_MASTER_KEY` environment variable, so that variable must be set before the proxy starts. A LiteLLM proxy with no master key accepts every request without authentication. The value should be long, random, and start with `sk-`. It grants full admin access to the proxy, so it goes to administrators only. LiteLLM is a third-party service that Anthropic does not endorse, maintain, or audit.